Daniel tests a banking app using only a keyboard and a screen reader, and he often finds that specs say nothing about how an element should behave for him. He asks the designers what minimum they could write down for every component.

The design-system skill in Anthropic's Design plugin uses the same three accessibility items in both its document template, for describing a component, and its extend template, for proposing a new one: the ARIA role, the keyboard interactions and how a screen reader announces the component. The document template writes them this way:

```markdown
### Accessibility
- **Role**: [ARIA role]
- **Keyboard**: [Tab, Enter, Escape behavior]
- **Screen reader**: [Announced as...]
```

The extend template keeps the same three items, with "[Expected interactions]" as its keyboard placeholder. Daniel can check each component against those three lines.